Before adding forty more locations, a laundromat franchise's developer must justify changing how its assistant compares them. Today, Claude requests one location's transactions, reads every row, then requests the next.

The change to propose is programmatic tool calling on the Claude API, with Claude Opus 5.6 and the code execution tool at `code_execution_20260120` or later. Marking the lookup tool `"allowed_callers": ["code_execution_20260120"]` lets Claude call it from a loop in a code execution container. Batching this way has three benefits:

- Model round trips drop from N, one per location, to 1.
- Code crunches large result sets before anything returns to Claude.
- Token use falls, because only aggregated conclusions come back instead of raw transactions.

The application still runs the lookups, returning a `tool_result` for every pending call whenever the script pauses.